A status of 400 alone doesn't say which approval was lacking when Anthropic turns down a request in a workspace with Enterprise Frontier Safeguards (EFS) on. A platform offering EFS on Claude Platform looks inside the error's details for that. An approval refusal reads `access_transparency_not_approved`, `human_review_exemption_not_approved` or `storage_not_approved`, and these three make up the full set. The place to find the value is `error.details.error_code`.